**External Researcher Access Program and finetuning**

The FAQ of Anthropic's External Researcher Access Program addresses finetuning of Claude models. It states that Anthropic does not currently provide finetuning access via an API. According to the same FAQ, finetuning access to Claude models is in preview mode via AWS Bedrock, and the program, which grants free API credits for high-priority AI safety and alignment research, does not cover it.